**Q: One of our Compliance API activity records has an actor with `type` set to `federated_actor`. Who or what is that?**

In the response from `GET /v1/compliance/activities`, a `federated_actor` is an external identity that a trusted provider vouches for, either a cloud-provider gateway or a customer-registered federation issuer. It acts without an Anthropic-provisioned account or service account.

The actor's `provider` object tells you who asserted the identity, and it has one of four types: `aws`, `azure`, `gcp` or `oidc`. The `subject` field is the provider's verified identifier for the caller. Its form depends on the provider, so check the provider type before interpreting it. `subject`, `ip_address` and `user_agent` are all optional and can be null, which your parser has to tolerate.